**Q: Should `<think>` text stay in a saved conversation summary?**

The Claude Cookbook's instant compaction recipe (Python Anthropic SDK, `claude-sonnet-4-6`) removes it, because `<think>...</think>` blocks are not needed in the session memory, the summary that replaces earlier messages. Both `_create_session_memory` and `_update_session_memory` pass the response text through this helper:

```python
def remove_thinking_blocks(text: str) -> tuple[str, str]:
    """Remove <think>...</think> blocks from the text."""
    import re
    matches = re.findall(r"<think>.*?</think>", text, flags=re.DOTALL)
    cleaned = re.sub(r"<think>.*?</think>\s*", "", text, flags=re.DOTALL).strip()
    return cleaned, "".join(matches)
```

The function returns the cleaned text and the removed blocks. The memory methods keep only the first value, as in `summary, _ = remove_thinking_blocks(response.content[0].text)`. This cleanup applies to the first summary and to every later update.